**Troubleshooting: plugin download counts in the Compliance API feed look wrong**

These entries concern plugin activities returned by `GET /v1/compliance/activities` in the Claude Compliance API.

*One install shows up twice.* A member's own first install of a plugin produces two `claude_plugin_downloaded` records, and this is expected. The optional `reason` field separates them. One has `user_action`, since the member explicitly installed the plugin, and the other has `first_delivery`, since that fetch created the member's install record. The field can also be `unspecified` or null.

*A member who clicked nothing has a download.* Check for `first_delivery`. A background sync of a plugin distributed to the member is recorded when it is the fetch that creates their install record.

*An enabled plugin arrived by sync, but no download appears.* When a member enables a plugin in Claude, the feed shows `claude_plugin_enabled`, and the later delivery by a client's background sync is not recorded again. Re-syncs produce no `claude_plugin_downloaded` activity either, nor do fetches that only display the plugin's files in the browser.

*`plugin_version_id` is missing.* On `claude_plugin_downloaded` this field is optional and is unset for a plugin that predates version records. `marketplace_id` and `plugin_id` are still present.

*The record has no owner field.* You may be looking at the wrong type. `claude_plugin_downloaded` covers the served version's archive being fetched to install or update the plugin in one of the member's Claude apps: Claude in the browser, the Claude desktop app, Claude Code, or a cloud session. The type with `owner_user_id` is `claude_plugin_archive_accessed`, which records the download of a version archive of a member-owned plugin containing that member's own files. There, `marketplace_id` is the member's personal marketplace, and `plugin_id` and `plugin_version_id` identify what was downloaded.